**Our MCP Interest Group is writing its charter. I assume we have to list the spec sections and SDK pieces we own, like every other group?**

No, those items belong to Working Group charters. An Interest Group (IG) exists for discussion and knowledge-sharing, so the SEP-2149 charter template (a Final process proposal created 2025-01-15) asks for two different things in an IG's In Scope list. The first is the topic areas that the group will discuss. The second is the types of output that it will produce, for example problem statements, use cases and recommendations. You still add the Out of Scope and Related Groups parts of the Scope section.